At a hotel chain, the prompt-vetting service went down overnight, and Claude stopped calling it. The hosting provider restored it within the hour. By morning vetting was working again although nobody had logged in, and the developer found a few requests in the logs that matched no employee.

Those were recovery probes from Inference hooks, the Claude Enterprise feature that gets allow or deny verdicts from your AI security server. After sustained failures trip the circuit breaker, it can reset on its own. Starting 3 minutes after the trip, Anthropic sends the server a background test request at most about once per minute, with no user request involved.

Any valid verdict, whether allow or deny, resets the breaker and resumes enforcement. Otherwise the breaker stays tripped and the checks continue. This works only while Inference hooks settings remain unchanged since the trip.